**Three forms of `tool_result` content in the Claude API**

A `tool_result` block, which returns a client tool's output to Claude, accepts its `content` in three forms. It can be a plain string. It can be a list of content blocks, where the permitted types are `text`, `image`, `document` and `search_result`. Or it can be absent, because the field is optional, which yields an empty result with just `type` and `tool_use_id`. Results for computer use and browser use member tools accept fewer block types.

```json
{ "type": "tool_result", "tool_use_id": "toolu_01A09q90qw90lq917835lq9" }
```